Ten minutes before a call, a recruiting-services rep wants to know what has happened lately at the company on the other end, and which event matters most.

The Recent News & Developments section of the Sales/BD (business development) template, part of the S&P Global plugin's tear-sheet skill, is built for a quick read. It contains 3-5 bullets of one sentence each, ordered most recent first, with a date included if one is available.

The template tells Claude to lead with the latest earnings report. Its reasoning is that this report is the most important recent event for a sales meeting and sets the context for everything else. After it come M&A (mergers and acquisitions), product launches, leadership changes and major wins. The rep therefore reads the earnings news first and the other developments in its light.